**Detached vs Closed in the MCP Inspector's Active Sessions list: what's the difference?**

Detached means no tab is attached to the session; Closed means its transport is dead. The Active Sessions list in the MCP Inspector web client shows every connection the backend holds, each marked with one of four statuses:

- **This tab**: the session your current tab is using. It shows **Attached** as well.
- **Attached**: a tab is connected to the session right now.
- **Detached**: no tab is attached, and events queue up until a tab reattaches or the backend closes the session.
- **Closed**: the transport has died, for example because a stdio server process exited or crashed.